If she can watch only one number for the company's Slack data assistant, which should it be? A director of data at a subscription business wants a signal that points to something fixable.

For Anthropic's data team, that number was adoption: the share of Claude Tag's queries that go through the governed layer instead of ad hoc SQL, tracked by surface and domain. In its August 13, 2026 article on running Claude Tag as a Slack analytics agent, the team called this "the single most actionable number we tracked."

A dip is useful because it has so few usual causes. The team says a drop in one domain almost always means one of two things. Either a skill file, the markdown instructions Claude reads, has drifted, or people have begun asking a new class of questions that the semantic layer does not cover.